**Briefing: What a User Receives at the End of `/new-sdk-app`**

The `/new-sdk-app` command, part of the Agent SDK Development Plugin (`agent-sdk-dev`) in the `anthropics/claude-plugins-official` repository, tells Claude to close a project setup with a getting-started guide. Claude provides the guide only once the new Claude Agent SDK application is set up and verified. The guide has three parts.

**Getting the agent running.** Claude explains how the user sets their API key and gives the launch command. A Python user runs `python main.py`. A TypeScript user runs `npm start` or `node --loader ts-node/esm index.ts`.

**Resources.** The guide links to the SDK references, which are https://docs.claude.com/en/api/agent-sdk/typescript for TypeScript and https://docs.claude.com/en/api/agent-sdk/python for Python. Claude also explains four key concepts: system prompts, permissions, tools and MCP servers.

**Where to go next.** The last part covers the common ways to extend the application. Claude describes how to customize the system prompt, how to add custom tools via MCP, how to configure permissions and how to create subagents.

These explanations fit a broader instruction in the command, which is to "make the experience interactive and educational." The interactive side shows at the start of the session. Claude is told to ask its requirement questions one at a time, never several in one response, opening with the first question alone and waiting for an answer before asking another.